**Reporting an unfixable error once the trap is set**

Writing `exit 2`, or any higher code, no longer signals a lasting failure after these lines are at the top of a shell `spawn-runner` hook; the status comes out as the retryable exit 1.

```bash
set -e
PERMANENT=; permanent() { printf '%s\n' "$*" >&2; PERMANENT=1; exit 2; }
trap 'rc=$?; [ "$rc" -eq 0 ] || [ -n "${PERMANENT:-}" ] || exit 1' EXIT
```

That hook starts on-demand runners for Claude Code self-hosted environments, a public beta for Team and Enterprise plans. For a problem that retrying cannot clear, such as a missing namespace, use the helper from the main shell and outside any pipe, `( )` or `$( )`:

```bash
permanent "namespace claude-runners does not exist"
```